**Does `/screen` in the anthropics/financial-services equity-research plugin just pick some default screen if I leave the criteria off?**

No. With no criteria, the command tells Claude to ask you what you're looking for, and it names the points to cover: long/short, sector, style and theme. If you do supply criteria, Claude is instructed to use them.

The criteria are the command's argument. The argument hint in the front matter of `screen.md` shows the expected form:

```
argument-hint: "[screen criteria, e.g. 'undervalued midcap tech']"
```

An invocation built on that example would look like this:

```
/screen undervalued midcap tech
```

The example is a short plain-language phrase. Typing `/screen` alone is also a supported way to start, since the command has Claude ask for the missing direction.